**Q: I tried thinking of the model name as a plain ID string, like in a raw API call. How does Claude for Foundation Models actually want it specified in Swift?**

In this beta package, model identifiers are values of the `ClaudeModel` type. Usually you pass a compiled-in constant. For an ID that isn't compiled in, construct a `ClaudeModel` and state its capabilities, meaning what the model accepts:

```swift
let auth: AuthMode = .apiKey(ProcessInfo.processInfo.environment["ANTHROPIC_API_KEY"] ?? "")

// Compiled-in constant
ClaudeLanguageModel(name: .opus5_5, auth: auth)

// ID that isn't compiled in
let model = ClaudeModel(
  id: "claude-experimental-x",
  capabilities: .init(samplingParams: false, effortLevels: [.low, .high])
)
ClaudeLanguageModel(name: model, auth: auth)
```

The package uses capabilities to decide which request fields to send, since sending a field that a model rejects is a hard error.